An IT administrator at a game studio is rolling out Claude Desktop on Amazon Bedrock. Developers will connect to shared Linux build machines over SSH, and he wants to know exactly what travels from a laptop to those machines.

With a named AWS profile, the laptop's AWS credentials stay on the laptop. From the profile, Claude Desktop sends the SSH host only two things: the profile's name and the folder that holds the AWS files. The Claude Code engine then signs in to AWS using the host's own profile of that name, in the AWS Region set by the Claude Desktop configuration.

Some other settings do reach the host: `inferenceCustomHeaders`, and the telemetry collector's endpoint and headers. This sign-in method requires Claude Desktop 7.37095.0 or later and a Linux or macOS host.